A person who works with Claude in Claude.ai, in Claude Code and through the API does not have to maintain a separate version of their packaged procedures for each place. Anthropic states that one package runs across the three without platform-specific modification. These packages are Agent Skills, reusable capabilities for Claude that are built from files and folders.